**Did someone delete our federation rules? The API says "not found" to Terraform.**

Check permissions before assuming so. With the Anthropic Terraform provider on the Claude API, "not found" is also the answer for service accounts, workspace service accounts and federation resources in two permission cases. One is a federation profile or login without the `org:admin` scope. The other is a login that holds `org:admin` but belongs to someone who has stopped being an organization admin. API keys differ: they receive a clear refusal.

Terraform can't distinguish missing from hidden here. For resources it already manages, `terraform plan`, `terraform apply` and `terraform destroy` halt with an error such as "Cannot tell whether the resource exists", and the resources stay in state.